**Where an MCP client lists non-standard capabilities**

Some capabilities of a Model Context Protocol (MCP) client are experimental and not part of the standard. Under schema version 2026-07-28, the client has a dedicated place for them: a map from string keys to `JSONObject` values, typed `{ [key: string]: JSONObject }`. Because the map is optional, a client can leave it out entirely. It sits inside the `ClientCapabilities` interface under the field name `experimental`.